An infrastructure engineer is drawing a network diagram for a tool his company is evaluating, and he needs to mark which parts run inside the company's network and what passes out of it. The tool is WisdomAI, a plugin in the Claude marketplace for answering questions from governed enterprise data. Its listing says that WisdomAI works across data platforms, sources and deployment environments, including fully on-premises for regulated data that cannot leave the customer's environment. It also describes the boundary: the harness (WisdomAI's runtime layer), the context and query execution stay behind the customer's firewall, and only the answer crosses. Going by the listing, he would draw those three parts inside the firewall and show the answer alone crossing it.